A crossword publisher's CI pipeline turns red the morning after its `ant` install is upgraded. `ant` is Anthropic's command-line tool for the Claude API, and the failing step ends with `flag provided but not defined`. The step runs this command:

```bash
ant --api-key "$KEY" models list
```

In `ant` v2.0.0, the release for API version `2026-10-21`, the flags `--api-key` and `--auth-token` are removed, and any command that still passes one stops with that error. Both flags had printed a deprecation warning since v1.27.0. The reason for the removal is that a value on the command line is visible in shell history and process listings.

Moving the key into the environment repairs the step:

```bash
export ANTHROPIC_API_KEY="$KEY"
ant models list
```

A token moves to `ANTHROPIC_AUTH_TOKEN` or `--auth-token-stdin`.